# Code review: renaming a plugin in a Claude Code marketplace

A pull request edits `marketplace.json`, the catalog of a Claude Code plugin marketplace. The plugin was first published as `formatter`, later became `code-formatter`, and is now being renamed `style-fixer`. Its `plugin.json` already sets a `version`.

```json
{
  "name": "your-marketplace",
  "owner": { "name": "Your Org" },
  "plugins": [
    { "name": "style-fixer", "version": "2.0.0", "source": "./plugins/style-fixer" }
  ],
  "renames": { "formatter": "style-fixer" }
}
```

**Comment 1: is the rename needed?** A plugin's `name` is its identifier. It appears in users' `enabledPlugins` and `pluginConfigs` settings and in `/plugin install`, so changing it breaks every existing install. For a new label in `/plugin`, set `displayName` in `plugin.json` and leave `name` alone.

**Comment 2: the map misses a former name.** The top-level `renames` map sends each former name to its current one, or to `null` for a removed plugin, so that users are migrated instead of seeing `Plugin "<name>" not found in marketplace`. Here `code-formatter` has no entry.

**Comment 3: append, don't edit.** The diff overwrote the original entry. Treat `renames` as append-only history, keeping old entries even after everyone has migrated, because Claude Code follows the chain from the oldest name:

```json
"renames": {
  "formatter": "code-formatter",
  "code-formatter": "style-fixer"
}
```

**Comment 4: remove the duplicate `version`.** With the field in both files, Claude Code silently uses the `plugin.json` value. If the two differ, `claude plugin validate` prints `Entry declares version "<a>" but <path>/plugin.json says "<b>"`.

**Comment 5: validate before merging.** Run `claude plugin validate .` in your shell. It fails with `renames.<name>: chain does not resolve` when a chain cycles or ends at anything besides `null` or a name in `plugins`.